Progressive discovery is the Model Context Protocol (MCP) roadmap item about clients learning a server's tools and resources as they need them. The Progressive Disclosure WG (Working Group) handles it. The Core Primitives Working Group lists it as out of scope, even though the item sits in Improved Primitives, the same roadmap priority area that names the Core Primitives group.